**Q: I'm building a video script generator on Claude and want to sort topics by style before writing. What might a sensible set of buckets look like?**

Sorting first and then using a specialized prompt is a routing workflow. One example set of categories has six genres:

- **Entertainment:** high-energy, culturally relevant content with trendy language
- **Educational:** clear, engaging explanations with relatable examples
- **Comedy:** sharp, unexpected content with clever observations and timing
- **Personal vlog:** authentic, intimate content with conversational storytelling
- **Reviews:** decisive, experience-based content highlighting strengths and weaknesses
- **Storytelling:** immersive content using vivid details and emotional connection

Claude assigns the user's topic to one of these genres, and each genre has its own prompt template for generating the script.